**Returning to an unfinished litigation setup**

Someone who paused setup earlier should not have to answer the same questions twice. On finding a paused configuration, Claude is directed to say which part of the interview the user had reached, confirm that earlier answers are saved, and let the user choose between continuing from that point and starting over. Questions that already have answers are not to be asked again. The user triggers this by re-running `/litigation-legal:cold-start-interview`, the setup skill of the litigation-legal plugin in the GitHub repository anthropics/claude-for-legal.